Two weeks before a witness is to be questioned under oath, a senior associate at a patent boutique is short on hours. He does not need another tracker that tells him what is due. He needs help producing the documents themselves, and he asks whether any Claude plugin goes beyond keeping lists.

The Litigation Legal plugin in the Claude marketplace does both jobs, according to its listing. It manages the litigation portfolio, and it also "does the work." The work it names is claim charts (both patent and civil), chronologies, deposition prep, privilege logs and brief drafting. For this associate, deposition prep matches the upcoming questioning, and patent claim charts match his practice area. A colleague handling a contract dispute could turn to the same plugin for a civil chart, a chronology or a draft brief.